**Q: Do I have to write an interceptor to record HTTP status codes and headers from Claude API calls in Java?**

No, the Anthropic Java SDK exposes them directly. Insert `withRawResponse()` in front of any HTTP method call, and you get back an `HttpResponseFor` wrapper that gives access to the status code, the headers and the raw response body.

```java
import com.anthropic.core.http.Headers;
import com.anthropic.core.http.HttpResponseFor;

MessageCreateParams params = MessageCreateParams.builder()
    .maxTokens(1024L)
    .addUserMessage("Hello, Claude")
    .model(Model.CLAUDE_OPUS_5_6)
    .build();

HttpResponseFor<Message> message = client.messages().withRawResponse().create(params);
int statusCode = message.statusCode();
Headers headers = message.headers();
```

Here `client` is an `AnthropicClient`. Both `HttpResponseFor` and `Headers` are imported from `com.anthropic.core.http`. The prefix is not limited to `create`; it works with any of the SDK's HTTP method calls.